How the week went is measured against the prior period, a possibly seasonal swing against the same period last year, and the effect of a change by looking before and after it. These three pairings of question and baseline guide the back-office merchant agent in Anthropic's anthropics/commerce-agents repository, which must also tell the operator which comparison period it picked. They are set out in the agent's `performance-insights` skill.